**Claude Fable models: permitted fallbacks**

Claude Fable 5.2, Claude Fable 5.1 and Claude Fable 5 each have permitted fallback models, the models that can appear in a `fallbacks` list or receive a retry that redeems fallback credit after a refusal.

| Requested model | Permitted fallback models |
| --- | --- |
| Claude Fable 5.2 | `claude-fable-5-1`, `claude-opus-5`, `claude-opus-4-8` |
| Claude Fable 5.1 | `claude-opus-5`, `claude-opus-4-8` |
| Claude Fable 5 | `claude-opus-5`, `claude-opus-4-8` |

Only Claude Fable 5.2 has another Fable model among its options.